**Someone on my team keeps saying we'll "federate" our Google Cloud backend to Claude. What actually happens at runtime, and what do we set up beforehand?**

They mean Workload Identity Federation (WIF). At runtime, your workload asks Google for a signed identity token that represents its attached Google service account, then trades that token at `POST /v1/oauth/token` for a short-lived Claude API access token, which it uses to call the API.

The setup happens on the Anthropic side and has two parts. You register Google's issuer, `https://accounts.google.com`, with Anthropic, and you bind the Google service account to an Anthropic service account through a federation rule. Teams on Claude Models on Google Cloud (Anthropic managed) skip this and authenticate with Google Cloud credentials.